**Required fields on a FHIR Encounter**

The fhir-developer skill in Anthropic's Claude for Healthcare plugin warns against treating `subject` or `period` as required on a FHIR R4 Encounter resource. Both fields have cardinality 0..1, which makes them optional; the skill treats a field as required only when its cardinality starts with "1". On an Encounter, `status` and `class` are the only required fields, and the skill lists demanding the other two as a common mistake.